A seventh-grade science teacher has tried AI for small things, such as rewording one question or checking one paragraph. She has learned separate skills for deciding what to hand off and for judging results, but she has never seen them run together on a whole piece of teaching work, and her planning period is short.

The fitting resource is "Tying it all together," a lesson in the Claude Academy course AI Fluency for K-12 Educators. The lesson takes 8 minutes. Its video follows one real teaching task through a complete, end-to-end 4D workflow, where 4D stands for Delegation, Description, Discernment, and Diligence. She can watch all four competencies applied from start to finish on a single task before she tries the same thing on her own unit plan.